An engineer for Figma Make, Figma's Claude-powered prototyping product, commented on Claude's design sensibility in Anthropic's case study. In the engineer's view, AI models before Anthropic were intelligent but lacked taste and character, so a design they were asked to generate came out rather flat. After Anthropic arrived, the engineer said, "we have both intelligent models and models with taste."